**Stopping an entire request from going to Anthropic**

Sometimes hiding one header isn't enough, and a Claude Code session's whole request should stay out of what a self-hosted Agent Proxy sends to Anthropic. Blocking the request at the proxy, or answering it there, does this, and the feature for it is the request hook. Requests to `api.anthropic.com` are outside its reach, since it runs only for other hosts. The command Claude wrote to make the request still gets to Anthropic, and the hook's own reply may show up in the session transcript.